**Once the buffered `agent.message` lands, can I free everything tied to that ID, or might a late delta still trickle in?**

You can free it. On a Claude Managed Agents (beta) stream with previews enabled, the buffered event is the last thing the connection delivers for that `id`, so no straggling `event_delta` will follow it.

The opening side has a matching guarantee: a connection emits at most one `event_start` for any `event_id`, so a preview is never announced twice on the same connection. Both guarantees describe a single stream connection. Remember too that the buffered event might never arrive when a turn errors or is interrupted, so also release unreconciled preview state on `span.model_request_end`.